Two checks tell a C# developer whether a declined request can be passed to a recommended model on the server. First comes the platform, which must be the Claude API or Claude Models on Google Cloud (Anthropic managed), as no others are documented. Second comes the model: `claude-opus-5`, `claude-opus-5-5`, `claude-opus-5-6`, `claude-sonnet-5-5`, `claude-sonnet-5-6`, `claude-fable-5-1` and `claude-fable-5-2` all qualify. With both satisfied, these lines go on the Anthropic C# SDK's beta messages call:

```csharp
Betas = ["server-side-fallback-2026-07-01"],
Fallbacks = new Default(),
```

They enable the `"default"` form of refusal fallback (beta), which helps only in refusal categories that have a recommended fallback.